**`blockedMarketplaces` from parent settings**

`blockedMarketplaces` is a plugin marketplace blocklist for Claude Code. When it arrives in parent settings, supplied by the app that launches Claude Code, it gets through the filter even if all five `allowManaged*Only` locks are set. The parent's entries are added to any blocklist from a managed source, because a blocklist can only tighten restrictions. This behavior requires Claude Code v2.1.282 or later.